**Ran the built-in Explore agent. No ID anywhere in the result. How do I continue it?**

That can happen with `Explore`. In the Claude Agent SDK, when a subagent completes, the result of the Agent tool (the tool Claude uses to invoke subagents) includes a text block containing `agentId: <id>`. You need that ID to resume the subagent later. The built-in `Explore` and `Plan` agents are the exception, because they can leave the ID out of that text. When you need to resume, use a custom agent, such as one defined in the `agents` parameter of your `query()` options, or use the built-in `general-purpose` subagent. Then parse `agentId` from the tool result text.